A brewery's inventory forecaster calls the Claude API, and its developer has to settle how the code proves who it is before a contractor joins. The code runs on personal laptops today and will later move to a server.

Claude Platform's Authentication documentation compares four methods for this decision: CLI sign-in, Workload Identity Federation, App Attest and API keys. Where the code runs narrows the choice. Local development on the laptops is the case where signing in through the `ant` command-line tool is recommended:

```bash
ant auth login
```

Workload Identity Federation is the one to set up for code in CI or on a server, provided that an identity provider is in place. An API key is supplied through the `ANTHROPIC_API_KEY` environment variable, which the SDK and the CLI read automatically. App Attest completes the list that the developer can weigh.